**Ten minutes is too long for us. How do I shorten it, and is there a catch?**

*TypeScript, Anthropic SDK. Most calls should give up sooner, though one report job needs extra room.*

Put the general limit on the client and override it for the report call with a second argument. Values are milliseconds per attempt.

```typescript
import Anthropic from "@anthropic-ai/sdk";

const client = new Anthropic({ timeout: 60 * 1000 });

await client.messages.create(
  {
    max_tokens: 1024,
    messages: [{ role: "user", content: "Draft the weekly report" }],
    model: "claude-opus-5-6"
  },
  { timeout: 120 * 1000 }
);
```

There is one side effect. The Anthropic TypeScript SDK normally refuses to send a non-streaming Messages request whose `max_tokens` exceeds 21,333, throwing an `AnthropicError`. Any `timeout` value, on the client or the request, switches that check off. Streaming remains the recommended approach for long responses.